**Keeping Claude working while a long shell process runs in Claude Code**

A dev server or a command that tails a log keeps running for a long time, and a developer usually wants Claude to carry on with other work meanwhile. Claude Code addressed this on August 7, 2025, in version 1.0.71, with a keyboard shortcut that sent a Bash command to the background. It applied to any Bash command. The shortcut was Ctrl-b, and the feature was called background commands.